Fewer than 60 words is the target for a business owner's public response to a customer review when Claude drafts it. The reasoning is that length sends a message of its own: whatever the content, a lengthy reply comes across as an argument. This cap is written into the response-patterns reference of review-reputation, one of the skills in the Small Business plugin from Anthropic, found in the anthropics/knowledge-work-plugins repository.